Activation dropped this week at a small fintech app, and the product lead, Nadia, has to explain it to her team. Her usual routine is to open several dashboards, scroll the release notes, and guess which launch was responsible.

Claude Academy describes a Claude Cowork workflow for this, called "Metrics deep-dive to narrative". It is aimed at product teams and is listed at 10 minutes. It answers three questions: what moved, why it moved, and which shipped change caused it. Nadia puts her metrics export and changelog in one folder, points Claude at that folder, and asks it to find the anomaly, segment until the driver is isolated, and check it against what shipped in the same window. She gets back a written "what happened and why" narrative with the charts that support it.